**Claude's multimodal capabilities in content moderation**

Claude is multimodal, meaning it can analyze and interpret content across both text and images. In content moderation, this makes it a versatile tool for comprehensive review in environments where different media types need to be evaluated together. A requirement for multimodal support is one of the key indicators for using an LLM such as Claude in place of a traditional ML or rules-based approach.